**Q: Our fund model is huge and I only changed a few cells on one tab. Can the spreadsheet check in the Statement Auditor plugin look at just that part, or is it all or nothing?**

It can look at just that part. The component is `audit-xls`, included in the Statement Auditor plugin in the Claude marketplace, and it audits a spreadsheet for formula accuracy, errors and common mistakes. Its listing gives three scopes: a selected range, a single sheet or the entire model. For a few changed cells, the selected range fits, and for the whole tab, the single-sheet scope does. The listing's description of the entire-model scope includes financial-model integrity checks, and it names BS balance as one of them.